Upload first, attach second: that is the order for giving an agent a file from disk in Claude Managed Agents (beta). The TypeScript SDK streams the file to the Files API and returns an object with an `id`:

```ts
const file = await client.beta.files.upload({ file: fs.createReadStream("data.csv") });
```

That ID goes into session creation, along with the agent and the environment:

```ts
const session = await client.beta.sessions.create({
  agent: agent.id,
  environment_id: envId,
  resources: [{ type: "file", file_id: file.id, mount_path: "/data.csv" }],
});
```

The entry with `type: "file"` is a file resource, and its `mount_path` is optional.